# Design note: a host application that embeds the TypeScript Agent SDK

**Context.** A host process spawns Claude Code sessions through `query()` and wants control over the model, the MCP servers, and policy. Some target machines carry managed settings deployed by an administrator.

**Ordinary per-session choices.** The `model` option accepts a Claude model alias or a full model name, and falls back to the CLI's default when omitted. The `mcpServers` option is a record that maps names to `McpServerConfig` objects, and its default is `{}`.

**Policy.** The `managedSettings` option (type `Settings`) supplies policy-tier settings to the spawned session. The design cannot assume that they apply everywhere:

- On a machine with admin-deployed managed settings, Claude Code ignores the host's values unless the admin's highest-priority managed source sets `parentSettingsBehavior: 'merge'`.
- While a `policyHelper` supplies managed settings, no merge happens at all.
- When a merge does happen, the values pass through a restrictive-only filter.

**The provider exception.** A host that sets `CLAUDE_CODE_PROVIDER_MANAGED_BY_HOST` has three keys read straight from its `managedSettings` payload rather than through those rules.

| Key | Condition |
| :- | :- |
| Model configuration | Claude Code v2.1.222 or later |
| `modelPricing` | v2.1.246 or later, and only when no managed source sets it |
| `ENABLE_TOOL_SEARCH` env entry | v2.1.247 or later |

**Version decision.** The SDK version tracks the Claude Code version that it bundles, and a feature that needs a given Claude Code version needs the SDK release with the same patch number or later. A host relying on all three keys should depend on an SDK release that bundles v2.1.247 or later.